Digging through an archive, a developer at a mountain observatory finds a server certificate from an old trial and wonders whether it can serve Claude's access to the telescope-booking tool. It expired in spring, was signed with SHA-1, and has a 1,024-bit RSA key.

It fails three requirements that an MCP tunnel in Claude Enterprise sets for a server certificate that the customer issues. The certificate must be within its validity period. Its signature must be SHA-256 or stronger. Its key must be either RSA of 2,048 bits or larger, or ECDSA on the named curve P-256, P-384, or P-521. The developer creates an ECDSA P-256 key without a passphrase and issues a current certificate with a SHA-256 signature, signed directly by a certificate authority that is active on the tunnel.